For account information, meaning accounts, balances, positions, orders and portfolio history, six tools stand out in one Claude marketplace listing: `list_accounts`, `get_account_balances`, `get_account_positions`, `get_orders`, `get_order_by_id` and `get_portfolio_history`. All six belong to Clear Street, the plugin that gives access to a user's Clear Street account.